Claude Code v2.1.295 is the version from which a Claude apps gateway handles most `desktop` block keys it doesn't know. The `desktop` block of a managed policy in `gateway.yaml` passes settings to Claude Desktop, and on v2.1.295 or later most keys introduced by a newer Claude Desktop release need no gateway upgrade. On v2.1.321 or later, the same holds for most new sub-keys inside a key the gateway already knows. Some keys and values still fail at boot on these versions.